Several different situations give an MCP tunnel client in Claude Enterprise the same error. A connect token issued for a different tunnel must be replaced, and the old token should be revoked on that tunnel's page only when no install there relies on it. A mismatched tunnel ID needs correcting. An archived tunnel can't come back, so set up a new one with Helm or Docker Compose. A chart 2 or earlier tunnel labeled "This is a beta tunnel" needs the research preview upgrade. A plan or compliance configuration that excludes tunnels goes to your Anthropic account team. All five are causes of `invalid credential`.